A team shipping a coding agent wants their build to break whenever someone's commit makes the agent rewrite earlier history. So far, they learn about such bugs from users.

The Claude API's prefix check rejects a thinking block when content before it changed after Claude produced it. On models with preserved thinking, such as `claude-sonnet-5-5`, the team can make that check strict in tests. Every request carries the beta header `anthropic-beta: thinking-binding-controls-2026-08-01` and this setting:

```json
{
  "thinking": {
    "type": "adaptive",
    "block_binding": {
      "prefix_mismatch_behavior": "error"
    }
  }
}
```

A change their code makes during those sessions then returns the 400 error and fails the build.

The choice of sessions matters. Plain back-and-forth turns never reach the risky code, so the suite should run real sessions that compact, add tools late, change instructions, switch models, or resume.